Checking rate limit status after a Claude API call from C# means reading the response headers. With the Anthropic C# SDK, route the request through `client.WithRawResponse`, look the header up with `TryGetHeaderValues`, and join the returned values into one string. Each rate limit header has a name that starts with `anthropic-ratelimit-`, and the one read here is `anthropic-ratelimit-requests-remaining`.

```csharp
using var response = await client.WithRawResponse.Messages.Create(new MessageCreateParams
{
    Model = "claude-opus-5-6",
    MaxTokens = 1024,
    Messages = [new UserMessageParam { Content = "Ping" }],
});

if (response.TryGetHeaderValues("anthropic-ratelimit-requests-remaining", out var values))
    Console.WriteLine("Remaining: " + string.Join(", ", values));
```